`"type": "anthropic"` marks an entry in a Claude Managed Agents (beta) `skills` array as one of Anthropic's pre-built skills, ready-made expertise for document tasks. The `skill_id` is a short name: `pptx` for PowerPoint, `xlsx` for Excel, `docx` for Word, or `pdf` for PDF handling. All workspaces already include these four, so nothing has to be created first. This entry attaches the Excel skill:

```json
{"type": "anthropic", "skill_id": "xlsx"}
```